**Zero data retention (ZDR) contact points**

Zero data retention (ZDR, here meaning Legacy ZDR) has a different point of contact per platform.

| Platform | Route |
|---|---|
| Claude API | Anthropic sales team, at claude.com/contact-sales |
| Claude Platform on AWS | Anthropic account representative |
| Claude Models on Google Cloud (Anthropic managed) | Anthropic account representative |
| Claude in Microsoft Foundry | The Legacy ZDR on Claude in Microsoft Foundry guidance |

The Foundry guidance additionally says where ZDR is enabled on that platform.